**How a spawn script learns which session it is launching**

A script that starts a per-session sandbox for Claude Managed Agents (beta) finds the session, work item, and environment identifiers already in its environment, as `ANTHROPIC_SESSION_ID`, `ANTHROPIC_WORK_ID`, and `ANTHROPIC_ENVIRONMENT_ID`. The environment key arrives the same way, in `ANTHROPIC_ENVIRONMENT_KEY`. All four come from the `ant` CLI poller, started with `ant beta:worker poll --on-work`. If the script finds `ANTHROPIC_BASE_URL` missing, that is because the variable gets through only after you set it on the poller's host.